**We build on the Claude API through Claude Console. Can we use the Plugins API to check Plugin installation settings too?**

No. The Plugins API is available to Claude Enterprise organizations only, and Claude Platform (Claude Console) organizations cannot use it. That restriction covers endpoints such as List Plugin Installation Settings, `GET /v1/organizations/plugins/{plugin_id}/installation_settings`, which lists who an organization-owned Plugin is for. There is a second exclusion: organizations with HIPAA readiness enabled cannot use the Plugins API either, so being on Claude Enterprise is necessary but not enough. On that endpoint, pointing the `organization_id` query parameter at a child organization where the Plugins API is not available returns a 404.